`/{model}:rawPredict` is the required ending of `inference.gateway.url` when a self-hosted Claude Managed Agents server uses the `vertex-raw-predict` gateway format, which matches the `rawPredict` format of Claude Models on Google Cloud (Google managed). Values in `model_map` can't contain a colon.

```yaml
inference:
  gateway:
    url: "https://llm-gateway.example.com/v1/projects/my-project/locations/global/publishers/anthropic/models/{model}:rawPredict"
    format: vertex-raw-predict
    model_map:
      claude-opus-5-6: "claude-opus-5-6"
```

The `credentials` block doesn't change for this format. The server sends the gateway's own credential and gets none from Google.